**Frontmatter field names must match exactly in Claude Code skills**

A frontmatter field name in a Claude Code skill's `SKILL.md` works only when it matches the documented name exactly, hyphens included. Claude Code ignores any field it doesn't recognize, and it doesn't report an error when it does so. Writing `disable-model-invocation` with underscores in place of its hyphens, for example, produces an unrecognized field that has no effect. The correct spelling is:

```yaml
disable-model-invocation: true
```